**Finding whom to contact, and what is open, in MCP**

Someone who wants to contribute to the Model Context Protocol (MCP) can use Discord to contact the Core Maintainers in charge of a given topic. An idea missing from the prioritized deliverables may still be in scope, since those listed items cover only what is prioritized for the current roadmap period and Working Groups are expected to shape additional work in the remaining space. The responsible maintainers' names and the deliverable lists both appear under each priority area of the MCP roadmap.